**PHP `RefusalFallbackMiddleware` and non-streaming `fallback` blocks**

`RefusalFallbackMiddleware`, the PHP version of the Claude SDKs' beta refusal fallback middleware, reports non-streaming handovers in its own way. It adds a `fallback` block only for a retry that carried a credit token, and for such a retry it also fills `usage.iterations`. The general rule for the middleware is simpler: the message opens with one `fallback` block per handover from one model to the next, and `usage` comes from the last request.